**Q: What's the difference between `"adds"` and `"may-add"` in `lsp_tool_change`?**

`lsp_tool_change` is part of `cache_impact`, which the TypeScript Agent SDK's `reloadPlugins()` response includes only alongside `held: true`. That happens when you pass `{ holdOnCacheImpact: true }` (Agent SDK v0.3.268 or later) and the reload is held because it would invalidate the prompt cache. The field says whether applying the reload would add or remove the LSP tool:

```typescript
lsp_tool_change: ("adds" | "may-add" | "removes" | "may-remove") | null;
```

`"adds"` and `"removes"` state the change. The forms `"may-add"` and `"may-remove"` mean the check couldn't fully see the pending plugin set. A `null` value means applying would neither add nor remove the tool.